**Mid-conversation system blocks, `usage.output_tokens_details` and `system.message`**

Mid-conversation system blocks and the `usage.output_tokens_details` field were both added to the Anthropic TypeScript SDK in version 0.100.0 on 2026-05-28, the release that also brought `claude-opus-4-8`. `system.message` is a streaming event type that the SDK client started supporting in a later release, version 0.106.0, dated 2026-06-24.